**Moving through command history in Claude Code**

To step back through command history in Claude Code, press Up; to step forward, press Down. To search the history instead of stepping through it, press Ctrl+R. Each of these default keys triggers a named action in the keybindings system: Up is `history:previous`, Down is `history:next`, and Ctrl+R is `history:search`.